The OpenShell demo in the anthropics/claude-quickstarts repository lives at `managed-agents/self-hosted-sandboxes/openshell`. It runs Claude Managed Agents sessions on hardware that the user controls and gives every session its own NVIDIA OpenShell sandbox. The tools of each session are confined by a policy that the user writes, kept in a file named `policy.yaml`. OpenShell is NVIDIA's open source runtime for agents, and it is the component that enforces the policy.